The MyChatBot connector, which builds and runs a business's AI sales agent from Claude, has tools for setup and knowledge and tools for outreach. The setup and knowledge group includes `build_assistant`, `create_faq_knowledge_base`, `create_product_feed_integration`, `create_products_integration` and `create_website_widget`. Its outreach tools are `immediate_outreach_create`, `immediate_outreach_preview_audience` and `immediate_outreach_update_status`.